Tired of pushing a commit every time he wants to see whether a change works, Jonas would rather try the whole thing on his own machine. He is modifying the Claude Code base action, the GitHub Action in anthropics/claude-code-action that runs Claude Code within GitHub workflows.

The base action is tested locally with a script that automates the local testing setup:

```
./test-local.sh
```

Local testing of the action relies on `act`, a tool used to run GitHub Actions workflows locally. It also requires the `ANTHROPIC_API_KEY` environment variable, so Jonas has to set that variable before he starts. The environment variable is written in capitals, unlike the action's `anthropic_api_key` input, which is how the API key is passed for the default Anthropic API provider.